**`--bare` and background tasks**

`--bare` turns off background tasks in Claude Code. Claude can run neither background commands nor background subagents in this mode, and the other features that the `CLAUDE_CODE_DISABLE_BACKGROUND_TASKS` variable switches off are disabled too. Timeouts are affected: a command that hits its timeout stops and is not moved to the background. Versions before v2.1.286 kept background tasks available in bare sessions.